**Sign-off checklist before launching a Managed Agents session with open internet access**

Use this list when someone proposes `unrestricted` networking for a cloud environment in Claude Managed Agents, which is in beta. An environment is the configuration of the sandbox where the agent runs, and `unrestricted` lets sandbox code contact any internet host that is not on a general safety blocklist.

1. **Are the target sites impossible to list ahead of time?** That is the only case for `unrestricted`. If the sites can be named, choose `limited` networking and list them.
2. **Is anyone counting on the blocklist for containment?** It is not an allowlist. Apart from the hosts it blocks, it restricts neither where the agent goes nor what it does there.
3. **Have writes been considered?** Through the `bash` tool the agent can post data, submit forms, call APIs and run scripts that modify external data. On some sites, merely fetching a URL changes data.
4. **Which permission policy does `bash` have?** The agent toolset defaults to `always_allow`, under which commands run without approval and nothing pauses the requests. Consider `always_ask` or `auto`.
5. **Does the owner accept that the agent acts on their behalf?** It can violate a site's terms of service, or create accounts and records there.
6. **Is the sandbox free of secrets and sensitive files?** They should stay out, and the agent should hold only the credentials the task needs.
7. **Who watches the session's events?** Consider assigning someone to follow them while the agent works.